Claude's faster file saving to SharePoint and OneDrive lets the Claude app supply a file's contents instead of Claude typing them out. The route of the save has not changed. Anthropic's Claude changelog puts it this way: "Saves still go through the connector's write tools." The speed gain comes from Claude not having to write out all of the contents.